A operations director at a logistics firm had heard that Claude could animate charts and slides, but she held off on recommending it to her staff while it was still a beta. Her question before the next planning meeting was simple: had the tool been released for general use, and did her company's plan include it?

The feature she had in mind is Claude Motion, which animates a user's charts, text, shapes, and images. Anthropic's Claude changelog announced that Claude Motion is out of beta and generally available. The announcement names two plans: Team and Enterprise. Her firm has a Team plan, so it falls within the release. For setup, the changelog points readers to the Help Center to get started with Claude Motion.